**Q: What's the right way to hand the MCP Inspector container its encryption key? Just `-e`?**

Use a file instead. MCP Inspector v2 can encrypt the file in which it stores secrets, and in Docker the recommended way to deliver the key is `MCP_INSPECTOR_SECRET_KEY_FILE`, pointed at a Docker or Compose secret.

The environment-variable form works too, but it exposes the key:

```
-e MCP_INSPECTOR_SECRET_KEY=…
```

A key passed that way can be seen by anyone able to run `docker inspect` or `docker exec` against the container. Set only one of the two variables, because the secret store refuses to read or write when both are present.